A CI problem can surface through a person's suspicion instead of an alert. In one invented scenario from Anthropic's oncall-kit, the warning sign is speed: a trunk build completes too quickly, entire suites appear to have been skipped, and the person reporting it sees no alert. The cause turns out to be a recurring one, recorded as "skip-filter over-match; third occurrence", and a revert is the remedy. This made-up thread is the test fixture INC-2009, in which Jordan Lee raises the problem and Dan Kovac diagnoses it.